An advisor skims a brief on his phone, jumps straight to the most serious finding, and is tempted to tell the client how to fix it that afternoon. He never scrolls up to the disclaimer.

Anthropic's Claude for Financial Advisors plugin anticipates this reader. Its estate-and-tax-brief skill requires every flagged mismatch, whether High, Medium or Low, to end by recommending that the advisor involve the household's estate attorney before advising the client on next steps. The attorney is named when one of the brief's data sources names one. This referral is what the skill offers in place of a fix, and the skill says it matters most on High flags, where saying what to do is most tempting. The not-legal-advice note at the top of the brief does not discharge the requirement, because a reader who stops at the flag needs to see the referral on the flag itself.